An aerospace developer's agent once passed a pressure to a tool that expected a different unit, and nothing caught the mismatch. She now appends unit names to parameter descriptions by hand and hopes the model reads them.

Her problem belongs in the MCP Scientific Computing Interest Group, a Model Context Protocol (MCP) community group. Quantities, units and uncertainty are within its scope. That covers representing physical quantities with units of measure, dimensional information, quantity kinds, and uncertainty in tool inputs and outputs. The purpose is to let agents and clients establish guardrails that enforce physical constraints, which is what her hand-written notes cannot do. The group explores use cases and gaps, so her mismatch story is useful input; she can share it in the #scientific-computing-ig channel on the MCP Contributors Discord.